**An old error that stays visible after recovery**

An error message can remain on a Claude API telemetry destination, the OpenTelemetry endpoint that receives an organization's spans, even after deliveries work again. Successful deliveries leave the recorded failure in place, and the failure's message and time are only ever updated as a pair. Recovery shows in the order of two timestamps: a success time after the failure time means that a delivery got through since then. In `delivery_health.traces`, the pair is `last_error` and `last_error_at`, and the success time is `last_success_at`.